**Replaying the ACME Tickets sample prompts from a script**

The README of the entertainment demo in anthropics/commerce-agents lists three storefront prompts and a set of merchant portal prompts to try, and both sets can be sent by a script. The storefront set needs only the option `--vertical entertainment`, while the portal set takes that option plus `--merchant`. The script that accepts these options is `scripts/smoke_chat.py`:

```bash
scripts/smoke_chat.py --vertical entertainment --merchant
```